**Prompted SSH sign-ins failing behind a script in Claude Desktop**

If sign-ins that need a prompt fail in Claude Desktop SSH remote sessions on macOS or Linux, look at how the standard error stream of `ssh` is handled. From Claude Desktop 4.16336.0 onward, that stream has to pass through unchanged. The rule applies to any wrapper script standing in for `ssh`, whether the script sits first on the `PATH` or is the program named in `sshClientPath`, the setting that pins the `ssh` program.